**How is the Claude API prompt cache layered, and what's the most expensive kind of change I can make?**

There are three tiers, matching the order in which the prompt renders: tools, then system, then messages. A change invalidates its own tier and those below it, leaving the tiers above intact. A new system prompt, for example, keeps the tools cache. The costliest changes are the two that clear all three tiers on every model: altering tool definitions (adding, removing, or merely reordering them) and switching to another model. Either one means a full rebuild. Changes to `thinking` or `effort` can also reach the tools and system caches, but only on models that render the thinking configuration ahead of them.